**Managing Claude apps gateway on ECS Fargate with Terraform instead of a shell script**

An operator who wants to provision Claude apps gateway on ECS Fargate, and keep managing it with `terraform apply`, does not have to use the AWS example's `setup.sh` script. The anthropics/claude-code repository on GitHub carries a Terraform counterpart to that script. Anthropic offers the AWS example files as a working example that needs adapting, and does not present them as a supported production deployment. The Terraform counterpart is found in the directory `examples/gateway/aws/terraform`.